An analyst turned developer, Rafael, is planning a reporting app. He would like a relational database and a backend that runs in containers, and he asks what that will cost him in setup. The CI/CD note in `BUILD_PLAN_TEMPLATE.md`, part of the archived repository anthropics/riv2025-long-horizon-coding-agent-demo, explains that the default pipeline assumes Lambda + API Gateway + DynamoDB. Each departure from that default brings its own work.

According to the template, other databases such as RDS or Aurora require VPC configuration in CDK, the tool the pipeline uses to define infrastructure. Non-Lambda compute such as ECS or App Runner requires new deploy workflows. If Rafael chooses Aurora together with ECS, both requirements apply to him. If he keeps Lambda and changes only the database, the VPC configuration is the requirement that the note names.